**Q: Can I run the Server Card hosting checks without the MCP Inspector's web UI? And in the UI, where do I see what it actually sent?**

Yes, the Inspector CLI's `server-card/check` runs the same checks with one exception: it leaves out the browser group, **CORS (this browser)**. That group makes a real `fetch` from the Inspector page and is the ground truth for CORS, so use the web client when you need that result.

In the web client (2.21.0 and later), the **Server Card Hosting Checks** report tests how a Server Card, the JSON description of a remote MCP server, is served. Its **Checks** section holds the checks, with totals in the header, and **Requests** lists every request that the run made.